**After a few hundred edits to one memory, does fetching it by ID hand back the whole pile of revisions?**

No. In a Claude Managed Agents memory store (public beta, header `agent-memory-2026-07-22`), every change to a memory adds an immutable version, and versions keep accumulating for the lifetime of that memory. `memories.retrieve` always answers with the current head, meaning the latest state, however long the history has grown. Earlier states come from a separate set of version endpoints, exposed in the Python SDK under `client.beta.memory_stores.memory_versions`:

```python
# current head only
mem = client.beta.memory_stores.memories.retrieve(memory_id, memory_store_id=store.id)

# the history
for v in client.beta.memory_stores.memory_versions.list(store.id, memory_id=mem.id):
    print(f"{v.id}: {v.operation}")
```

In this snippet, `store` is the memory store object and `memory_id` is a `mem_...` ID.